**Agent Proxy and the Claude Tag Snowflake credential**

The Agent Proxy is the component that injects the Snowflake credential for the Claude Tag Snowflake connector. It does this at the network boundary, outside the sandbox. The credential it injects is the programmatic access token that an admin generated in Snowflake and entered in the connect form under **Claude's programmatic access token**.